Claude Managed Agents on Claude Platform on AWS comprises agents, environments, sessions, scheduled deployments, credential vaults, memory stores, webhooks, multiagent orchestration and self-hosted sandboxes. Compared with first-party Claude Managed Agents, sessions and self-hosted workers behave differently in three respects. A session needs reauthentication after running autonomously for 6 hours. Sessions on self-hosted environments can't attach memory stores. Workers on self-hosted environments authenticate with AWS IAM (SigV4) or an API key generated in the AWS Console instead of an environment key.